An engineering lead reviewing add-ons for her team asks a simple question before approving one: where does its information about Adobe's component library actually come from? For the React Spectrum (S2) plugin in the Claude marketplace, the listing answers this directly. The plugin uses the React Spectrum documentation content available at https://react-spectrum.adobe.com. That is the content behind its tools, which list and read documentation pages, search for available icons and illustrations, and look up styling token values. If she wants to check what the plugin draws on, she can open https://react-spectrum.adobe.com and read the same React Spectrum documentation herself, then compare it with what her developers see when they use the plugin with Claude.